Content cut off at the bottom of an inline MCP App on mobile is the result of Claude's height cap: the host limits how tall an inline app can be and clips the excess. An inner vertical scroll container is not something to rely on for reaching the hidden part. A developer can either fit the inline app to its content height or, where vertical scrolling inside the app is required, ask for fullscreen presentation through `ui/request-display-mode`.